A form builder for wedding planners assembles Claude API requests from optional fields, and sometimes it sends an empty conversation or forgets the output limit. The developer wants such rejected requests logged as bugs to fix, kept apart from outages.

Malformed JSON, an empty `messages` array, or a missing `model`, `max_tokens` or `messages` parameter returns HTTP 400. The Anthropic SDKs have one class for 400 and a separate one for 422:

| SDK | 400 | 422 |
|---|---|---|
| Python, TypeScript, Ruby | `BadRequestError` | `UnprocessableEntityError` |
| Java, PHP | `BadRequestException` | `UnprocessableEntityException` |
| C# | `AnthropicBadRequestException` | `AnthropicUnprocessableEntityException` |

Both statuses belong to the non-retryable 4xx group. Catching these classes by name lets the form builder write them to its bug log while server and network failures go to retry logic.